During a code review, Dmitri notices that a TypeScript service supplies Google credentials in more than one way: a teammate wrote a function that returns tokens, another passed a credentials object, and the laptops are logged in through `gcloud`. He needs to know which one the requests actually use.

The service uses `AnthropicGoogleCloud` from `@anthropic-ai/google-cloud-sdk`, the SDK for Claude Models on Google Cloud (Anthropic managed), which authenticates with a Google bearer token chosen by a fixed precedence. An explicit `bearerTokenProvider` comes first. Next is a `googleAuth` or `authClient` from google-auth-library. Application Default Credentials, the kind set up by `gcloud auth application-default login`, come last.

In Dmitri's service, then, the token function passed as `bearerTokenProvider` wins. Removing it would hand control to the `googleAuth` object, and removing that too would leave Application Default Credentials.